`/rewind`, a Claude Code command in which the user picks an earlier prompt, changed in version 2.1.354. When the chosen prompt comes from before a resume or a `/branch`, Claude Code keeps the current permission mode. Plan mode is the exception, because picking a plan mode prompt still turns plan mode on.